`client_secret` is the request body field in which a Sign in with Claude (beta) confidential client sends its secret. A confidential client is an OAuth app whose back end authenticates it. The field is sent in place of `client_assertion_type` and `client_assertion`. The secret has to travel in the body, since HTTP Basic authentication isn't supported.